During a lunch break, a warehouse supervisor shows off the pallet tally on his home screen, and a colleague asks him to send it over. He looks for a way to pass it along and finds none. The tally is a custom widget that Claude made in Claude for Android, and these widgets can't be shared.

His colleague can get one by asking Claude for her own. In a chat that isn't incognito, she describes what she wants, for example "Make me a home screen widget that counts pallets," and adds it to her Android home screen. Custom widgets are in beta on the Pro, Max, and Ultra plans, and they need the latest Claude app on Android 12 or later with Android System WebView 140 or later.